**Q: My manager wants evidence that the preserved-thinking cleanup paid off. What do I compare against?**

Compare against a baseline taken before you touch any code. On Claude API models with preserved thinking, such as Claude Fable 5.2 or Claude Opus 5.5, each `thinking` block is bound to the `system` prompt, `tools` and messages that came before it. Changing any of them later is a prefix break, and it invalidates the thinking after the edit.

Pick a test slice of conversations, replay it, and record two numbers. The first is the share of conversations with at least one prefix break. The second is the turn at which each of those conversations first breaks. Both figures must come from the same slice, and both must be written down before the first fix.